**How to set a task budget with the Claude API Python SDK**

A task budget is a beta Claude Platform feature that gives Claude an advisory token allowance for an agentic loop, meaning everything Claude does in response to one user message that carries no tool results. Setting one takes two changes to a request.

1. Put a `task_budget` object inside `output_config`.
2. Send the beta header `task-budgets-2026-03-13`, which the Python SDK accepts through `betas`.

```python
client = anthropic.Anthropic()

with client.beta.messages.stream(
    model="claude-opus-5-6",
    max_tokens=128000,
    output_config={
        "effort": "high",
        "task_budget": {"type": "tokens", "total": 64000},
    },
    messages=[
        {"role": "user", "content": "Review the codebase and propose a refactor plan."}
    ],
    betas=["task-budgets-2026-03-13"],
) as stream:
    response = stream.get_final_message()

print(response.usage)
```

This request gives `claude-opus-5-6` a budget of 64,000 tokens at high effort. The `task_budget` object has three fields:

| Field | Meaning |
|---|---|
| `type` | Always `"tokens"`. |
| `total` | Tokens Claude can spend across the loop, counting thinking, tool calls, tool results and output. |
| `remaining` | Optional. The remainder carried over from a prior request. It defaults to `total` when left out. |

The final `print` will not show how much budget is left. Only the model sees the countdown: the `usage` object holds no `task_budget` information, and the SDK offers no accessor for it. An application that needs its own spend figure can add up token usage over the requests in its loop. When it carries a budget across compaction, it can pass its own figure forward in `remaining`.